A legal operations manager is installing several plugins from one family and wants to know which setup answers carry over between them and which he will have to give each time.

The dividing line appears in the cold-start-interview skill of the law-student plugin, in Anthropic's claude-for-legal repository. According to that skill, nine company questions belong in the shared company profile at `~/.claude/plugins/config/claude-for-legal/company-profile.md`: practice setting, company name, industry, what-you-sell, size, jurisdictions, regulators, risk appetite and escalation names. If that profile exists, these should not be re-asked, because the other legal plugins read the file and skip them. Plugin-specific questions stay per-plugin; the skill's examples are playbook positions, review framework, house style and supervision model. The manager can expect to state his company's size and regulators once, and to answer a question such as house style within the plugin that asks it.